# Sharing `.claude/` and plugins in Claude Code

`.claude/` is what you check into a repository to share a Claude Code setup with a team: CLAUDE.md (the project context that every session loads), commands, and MCP config (connections to external tools). Anyone who clones the repo gets the same setup automatically. Skills, which are reusable prompts such as `.claude/skills/ship/SKILL.md`, have a second distribution route: they can be packaged as a plugin that teams install with `/plugin`.